**Which version strings for web search and web fetch count as ZDR-eligible?** Short answer please, plus any catch.

On the Claude API, the basic versions qualify for Zero Data Retention (ZDR): `web_search_20250305` for web search and `web_fetch_20250910` for web fetch. The `_20260209` and later versions, which add dynamic filtering, are not eligible by default.

The catch concerns web fetch. When Claude fetches a page, the website's publisher might retain any parameters passed to the URL. That remains true when `web_fetch_20250910` runs in a ZDR-eligible configuration, so the tool's eligibility does not stop a third-party site from keeping those parameters.